Marisol manages a hotel's front desk team and already uses Claude to draft shift notes. Her company keeps its staff records in UKG, and she is tired of switching between the two whenever a question touches on people, pay or leave. She wonders whether Claude can reach that information at all.

The Claude marketplace lists a plugin for this purpose, called UKG Anywhere for Claude. It brings a company's HR and workforce data into Claude, and it does so via the UKG MCP server, which is the route by which the UKG data reaches Claude. The plugin's skills cover the employee directory, time off and accruals, pay statements, and answers from company policies and published documents. The listing has an "Add to Claude" button, and UKG customer administrators can request purchase of UKG Anywhere.